`create`, `send` and `list` are the three steps by which Anthropic's `ant` CLI drives a Claude Managed Agents session from the shell. The first starts the session and captures its ID, the second posts a `user.message`, and the third prints the text of the session's events. To watch live, the event stream must be opened before the send.

```sh
SID=$(ant beta:sessions create --agent "$AGENT_ID" --environment-id "$ENV_ID" --title "Task" --transform id -r)
ant beta:sessions:events send --session-id "$SID" \
  --event '{type: user.message, content: [{type: text, text: "Summarize X"}]}'
ant beta:sessions:events list --session-id "$SID" --transform 'content.0.text' -r --format json
```